**When Anthropic emails that a Claude API key was deactivated after a GitHub exposure**

An email from Anthropic about an exposed Claude API key calls for three actions: delete that key rather than reactivate it, create a replacement, and update every app that relied on the old key. The message follows an automatic sequence. GitHub found the key while scanning public repositories and alerted Anthropic right away, and Anthropic switched the key off to prevent abuse. This protection, which covers public GitHub repositories, comes from Anthropic's partnership with GitHub under its Secret scanning partner program.